To start fresh when the run directory is already taken, a user passes `DIR=<another directory>`. That advice appears in the two situations where an existing state.md does not lead to a resume: the directory stores a run on a different problem, or its state.md reads "phase: finished". A finished run also gets a pointer to its proof.md and, when present, its result-so-far.md. In either situation the session stops rather than continuing. The behaviour belongs to the setup step of `/math-proof:siege`, the multi-agent skill of the math-proof plugin for Claude Code.